A per-requirement gap analysis naming the policy that needs updating is built from two inputs. One is the set of requirements that Claude extracts from a regulation. The other is an index of the organization's policies, locations and owners, which Claude reads from `~/.claude/plugins/config/claude-for-legal/regulatory-legal/CLAUDE.md`. Matching the first to the second and reporting the result is what Claude is instructed to do by policy-diff, a skill of the regulatory-legal plugin in Anthropic's claude-for-legal repository.